# Reference card: request headers and client settings for Claude Platform on AWS

## Three headers

| Header | Send it when |
| --- | --- |
| `anthropic-workspace-id` | The request is an inference or resource call. It names the target workspace, and Admin API requests don't need it. |
| `x-amz-security-token` | A cURL request is signed with temporary credentials: an IAM role, SSO or STS. Leave it off for long-term IAM user credentials. |
| `anthropic-beta` | The request uses a beta feature. It is the standard Claude API header. |

SDK users do not manage `x-amz-security-token` by hand, because the client decides based on where the credentials came from.

The beta header works unchanged because Claude Platform on AWS uses Claude API endpoints directly. Anthropic operates both platforms, so most beta headers and new features become available with no separate integration, and parity with the first-party API is limited only by the documented feature limitations.

## Region and workspace in each SDK

The platform's SDK client, itself in beta, looks for `AWS_REGION` and `ANTHROPIC_AWS_WORKSPACE_ID` in the environment. To override either one when creating the client, use these names:

| Language | Region | Workspace |
| --- | --- | --- |
| Python (`AnthropicAWS`) | `aws_region` | `workspace_id` |
| TypeScript, PHP | `awsRegion` | `workspaceId` |
| Go | `AWSRegion` | `WorkspaceID` |
| Java | `.region()` | `.workspaceId()` |
| C# | `AwsClientOptions.AwsRegion` | `AwsClientOptions.WorkspaceId` |
| Rust | `.region()` | `.workspace_id()` |

A client that cannot locate a workspace ID fails with an error. The same happens if it needs a region and has none.